Higgsfield AI supports teams through shared projects that keep work organized, with clear roles and pooled credits. According to its Claude Marketplace listing, the platform tracks credit usage along three lines: by project, by model, and by team member. The stated purpose of this tracking is to let a team see where its budget goes.